Infor CloudSuite Industrial and Infor LN are different products from Infor M3, a distinction that the Claude for Manufacturing plugin states explicitly. The plugin's ERP connector covers Oracle NetSuite and Infor M3, and it does not extend to either of these two other Infor products. Both CloudSuite Industrial and LN stay in the plugin's `custom-connector` registry.